`created_by` is a read-only attribute of `anthropic_beta_bedrock_agent`, the Anthropic Terraform provider's data source for a Managed Agents agent on Amazon Bedrock. It identifies the caller that created the agent, is the same on every version, and is null when no creator was recorded. It has four nested forms: `iam_user_actor` (`arn`, `iam_user_id`), `person_actor` (`issuer`, the person's identity provider, and `subject`, their subject at that provider), `role_actor` (`arn`, `role_id`) and `root_user_actor` (`arn`).

```hcl
data "anthropic_beta_bedrock_agent" "example" {
  agent_id = "<agent ID>"
}

output "creator" {
  value = data.anthropic_beta_bedrock_agent.example.created_by
}
```